Printed circuit board (PCB) work with AI, covering design, layout, and routing, is the stated purpose of a plugin in the Claude marketplace. That plugin is called EasyGerber. A person looking for it will find its listing at claude.com/marketplace/plugins/easygerber, where an "Add to Claude" option makes it available in Claude.